`initial_events.user_message.content.image` is the image content block of the `anthropic_beta_deployment` resource in the Anthropic Terraform provider. It sits inside the `content` list of a user message that a deployment sends to each session right after creation. The block has one optional attribute, `source`, which describes where the image data comes from. That source comes in three forms: `base64`, `file` and `url`.

```terraform
content = [
  {
    image = { source = { url = { url = "https://example.com/chart.png" } } }
  },
]
```